Sometimes a body field you want to send to the Claude API is undocumented, so the typed params struct in Go has no place for it. The Anthropic Go SDK lets you add it alongside the struct: name the location with an sjson path and supply the value, and it is set in the JSON body. The request option that does this is `option.WithJSONSet`.

```go
message, err := client.Messages.New(ctx, anthropic.MessageNewParams{
	MaxTokens: 1024,
	Messages:  messages,
	Model:     anthropic.ModelClaudeOpus5_6,
}, option.WithJSONSet("some.json.path", map[string]string{"my": "object"}))
```